A training designer used to capture her screen with a voiceover and drop the clip into her animated pieces in Claude. This week the option isn't there for her, and she asks the company's administrator whether it was turned off.

The administrator can check the Claude Compliance API. The endpoint `GET /v1/compliance/activities` lists `ClaudeOrganizationSettingsUpdated` activities, each holding an `updates` array of changed settings. The relevant type is `artifact_motion_record_enabled`. It records a change to the organization setting that lets members record their screen, camera and microphone and add the recording to a Motion piece.

An entry with `previous_value` of `true` and `current_value` of `false` would show that the setting was switched off. Both fields are optional booleans and may be null, so an entry won't always carry both states.